**Design note: model, parsing, and visibility for a Claude ticket router**

*Model.* The selection balances cost, accuracy, and response time. Our tickets are numerous and simple to categorize, so the router uses Claude Haiku 5.5 (`claude-haiku-5-5`) at `low` effort. No current Claude model is faster or more cost-effective, and that effort level handles simple, high-volume work like classification. In the Python SDK, effort is passed to `client.messages.create` as `output_config={"effort": "low"}`.

*When to revisit.* The larger Claude Sonnet model becomes an option if the intent list grows to a large number of categories, if labels start to depend on deep subject matter expertise, or if tickets demand complex reasoning.

*Parsing.* The prompt has the model return a short summary of the ticket in `<summary>` tags and a category label in `<intent>` tags. Separate tags let regular expressions extract each value on its own. Assignment logic consumes only the intent when deciding who gets the ticket.

*Visibility into decisions.* When the team wants to inspect how a label was chosen, the request includes this setting:

```
thinking: {"type": "adaptive", "display": "summarized"}
```

The response's `thinking` blocks then hold a summary of how the model reached its classification. Those blocks are not guaranteed. In adaptive mode the model may skip thinking when a ticket is simple, leaving a response without any `thinking` block. The router therefore treats these blocks as optional information for reviewers and never makes assignment wait on them.